A Team admin who collects events from Claude cloud sessions may ask whether sessions that begin inside a chat are covered once chat and Cowork are unified. They are: such a session emits the same events that other cloud sessions do. The condition is that the organization has already set up OpenTelemetry export, which is found under Organization settings > Data and privacy.